**Reading `"500"` as dollars is a hundredfold mistake**

Someone who wants a $500 cap and enters `"500"` gets a $5 cap, because Claude Managed Agents (beta) counts budget amounts in US cents. By the same rule, `"125"` stands for $1.25. The amount must be a whole number, and it is sent as a string. It belongs in `max_list_cost.amount`, which appears as `MaxListCost.Amount` in the C# and Go SDKs and as `maxListCost.amount` in the Java and PHP SDKs.